**Got a 400 updating an organization API key on the Claude API. Which codes go with that?**

Two endpoint-specific codes come with HTTP status 400 on Update API Key, `POST /v1/organizations/api_keys/{api_key_id}`: `org_api_key_limit_exceeded` and `workspace_api_key_limit_exceeded`. They share a status, so the number 400 cannot tell you which one you received. Open the response body and read `error.details.error_code`, the field that carries the code.

If neither value is there, remember that every method, this one included, can also return the Claude API's general HTTP errors in addition to its own listed codes.